**Exit code 2 in a Claude Code Elicitation hook**

Exit code 2 from a Claude Code Elicitation hook declines the request that an MCP server made for user input. The server receives the same `decline` that it would get from `"action": "decline"` in JSON output. When a hook exits with 2, Claude Code ignores any `hookSpecificOutput` printed by that same hook, so an `accept` with `content` in its output would not be used.